**Organization federation in the Anthropic TypeScript SDK (beta)**

The Anthropic TypeScript SDK places organization federation in its beta namespace, at `client.beta.organization.federation`. Two resources sit there. The `issuers` resource manages federation issuers through the HTTP path `/v1/organizations/federation_issuers`, and the `rules` resource manages federation rules through `/v1/organizations/federation_rules`. In the signatures below, `client` is an SDK client and `{ ...params }` is the method's parameters object.

Issuers have five methods. Two work on the whole collection and take only a parameters object. `issuers.create({ ...params })` sends a POST to `/v1/organizations/federation_issuers` and returns a `BetaFederationIssuer`. `issuers.list({ ...params })` sends a GET to that path and returns a `BetaFederationIssuersPageCursor`. The other three address one issuer, take `federationIssuerID` before the parameters object, and return a `BetaFederationIssuer`. `retrieve` is a GET on `/v1/organizations/federation_issuers/{federation_issuer_id}`, `update` is a POST on that same path, and `archive` is a POST on the path with `/archive` appended.

Rules repeat this layout under their own names:

| Method on `client.beta.organization.federation.rules` | Request | Returns |
|---|---|---|
| `create({ ...params })` | POST /v1/organizations/federation_rules | `BetaFederationRule` |
| `list({ ...params })` | GET /v1/organizations/federation_rules | `BetaFederationRulesPageCursor` |
| `retrieve(federationRuleID, { ...params })` | GET /v1/organizations/federation_rules/{federation_rule_id} | `BetaFederationRule` |
| `update(federationRuleID, { ...params })` | POST /v1/organizations/federation_rules/{federation_rule_id} | `BetaFederationRule` |
| `archive(federationRuleID, { ...params })` | POST /v1/organizations/federation_rules/{federation_rule_id}/archive | `BetaFederationRule` |

The SDK names and the URLs are spelled differently. Code nests the resources as `federation.issuers` and `federation.rules`, while each URL uses a single segment with an underscore, `federation_issuers` or `federation_rules`.